# What a debug logger captures from uploads

While chasing a parsing bug, a developer at a travel agency adds a line that dumps every incoming request body to the shared application log. The service screens files that staff upload to Claude.

It is an AI security server for Inference hooks, which are limited to Claude Enterprise organizations and expect allow or deny verdicts. The file frames that file checks (beta) send include three fields that can hold personal data: `actor` (which can include an `email_address`), `file_name`, and `content`. An AI security server should keep these out of general-purpose logs, and a full body dump writes all three.

Selecting fields explicitly in Python avoids that:

```python
import logging

logging.info(
    "frame %s content=%s labels=%s",
    frame["request_id"],
    frame["file"]["content"]["type"],
    frame["file"]["sensitivity_labels"]["type"],
)
```

This line records only the request identifier and two `type` values, leaving out the member, the name, and the bytes.